The output panel of a sales analytics chat stays blank. Its developer wrote a handler that waits for command output to trickle in piece by piece, and those pieces never come.

When the Claude API streams the code execution tool (`"stream": true`), only the tool's input comes as deltas. The stream pauses while the command runs in the sandboxed container. Each result block then arrives complete in one `content_block_start` event:

```sse
event: content_block_start
data: {"type": "content_block_start", "index": 2, "content_block": {"type": "bash_code_execution_tool_result", "tool_use_id": "srvtoolu_xyz789", "content": {"type": "bash_code_execution_result", "stdout": "   A  B  C\n0  1  2  3\n1  4  5  6", "stderr": "", "return_code": 0, "content": []}}}
```

The handler should read `stdout`, `stderr`, `return_code` and `content` directly from that start event. A `return_code` of 0 means success. During the pause, the panel can show a running indicator until the `bash_code_execution_tool_result` block appears.